Whether a mid-conversation system instruction persists or lasts one turn is chosen per message in the Claude Messages API. Persistence is the default: the model gets the text, where it sits in `messages`, on every request containing it. That behavior corresponds to the value `"never"`. The one-turn alternative, called turn-scoped, corresponds to `"next_user_message"`. Both are values of `clear_at`, a field set on the `role: "system"` message; turn-scoping is a beta feature requiring the header `mid-conversation-system-clear-at-2026-08-21`.